A Claude cost dashboard showing figures 100 times too large has probably read cents as dollars. The beta endpoint `GET /v1/organizations/analytics/cost` expresses money as decimal strings in cents, which makes `"300"` equal to $3. It supplies two such figures, and they mean different things. The list price is in `list_amount`, while the cost with discounts taken off and credits not yet applied is in `amount`.